**Q: My Python app has a model dropdown for an agent that operates a desktop, and it runs on Claude Platform on AWS. What belongs in that dropdown?**

Eleven models belong there. Claude Platform on AWS supports the computer toolset, and the browser toolset alongside it, on:

- Claude Opus 5.6, 5.5, 5 and 4.8
- Claude Sonnet 5.6, 5.5 and 5
- Claude Haiku 5.5
- Claude Fable 5.2, 5.1 and 5

Leave Claude Mythos out, since the platform lists no Mythos version for these toolsets. Don't copy Amazon Bedrock's list either, because it's a separate platform with a different set of 10 models. The toolsets come with the Python and TypeScript SDKs, and on Claude Platform on AWS they're in beta through the Messages API.